**Q: Got a template for a Claude moderation prompt? Want to see the layout.**

This is the structure given in the Claude Cookbook recipe "Building a moderation filter with Claude" (published March 3, 2024):

```
You are a content moderation expert tasked with categorizing user-generated text based on the following guidelines:
BLOCK CATEGORY:
- [Description or examples of content that should be blocked]
ALLOW CATEGORY:
- [Description or examples of content that is allowed]
Here is the user-generated text to categorize:
<user_text>{{USER_TEXT}}</user_text>
Based on the guidelines above, classify this text as either ALLOW or BLOCK. Return nothing else.
```

The opening line casts Claude as a content moderation expert. Two lists follow, a BLOCK CATEGORY and an ALLOW CATEGORY, where you replace the bracketed lines with your own descriptions or examples. The text being judged sits inside `<user_text>` tags, and `{{USER_TEXT}}` is a placeholder that you swap for the real comment or post before sending the prompt.